**Q: Is there a quick key in Claude Code to bump how hard Claude thinks, without typing a command?**

Yes. In the prompt input, `Shift+Up` or `Ctrl+X =` moves the effort level (the setting that trades token spend against capability) one step higher, for example from medium to high. `Shift+Down` or `Ctrl+X -` moves it one step lower. The change holds for the current session only.

For the `Ctrl+X` versions, release Ctrl before pressing `=` or `-`, because terminals such as Apple Terminal don't send `Ctrl+=`.

The shortcuts need v2.1.311 or later with a Claude subscription or Anthropic API key, in a session that fetches feature flags (v2.1.323 for `Ctrl+X`). Cloud providers have stricter version and model requirements, and a Claude apps gateway doesn't offer them.